**Q: localhost or 127.0.0.1 for Claude Desktop's Workforce Identity callback?**

Use `localhost` only if the redirect URI registered at your identity provider (IdP) specifies it. Otherwise, stay with `127.0.0.1`.

In Claude Desktop on 3P (third-party inference) with Google Cloud's Agent Platform, formerly Vertex AI, the choice is the `redirectHost` attribute of `inferenceVertexWorkforceOidc`, the object that describes your OpenID Connect IdP. It accepts exactly two values, `127.0.0.1` and `localhost`. With `localhost`, the redirect URI is `http://localhost:<port>/callback`. With `127.0.0.1`, it is `http://127.0.0.1:<port>/callback`. The separate `redirectPort` attribute fixes the port for an IdP that requires an exact match.